# Upgrade checklist for teams moving through Claude Code 2.1.196 to 2.1.201

Admins who roll out Claude Code across an organization can use these checks when passing through this range of versions.

- [ ] **Choose whether to set an organization default model.** Support arrived in 2.1.196, and admins configure it in the org console. Users who have made no model choice of their own see "Org default" (or "Role default") in `/model`.

- [ ] **Note the change of default model.** Claude Sonnet 5 became Claude Code's default in 2.1.197, and updating to that version was required for access. It was announced with a native 1M-token context window and a promotional price of $2/$10 per Mtok (million tokens) through August 31. In 2.1.201, Claude Sonnet 5 sessions dropped the mid-conversation system role for harness reminders.

- [ ] **Review custom endpoints.** If `ANTHROPIC_BASE_URL` points at a non-Anthropic host, Remote Control is disabled from 2.1.196. Setups under `CLAUDE_CODE_USE_BEDROCK`, `CLAUDE_CODE_USE_VERTEX` or `CLAUDE_CODE_USE_FOUNDRY` already behaved this way.

- [ ] **Expect `⏸ Pending approval` in untrusted workspaces.** A 2.1.196 security change means `claude mcp list` and `claude mcp get` no longer spawn `.mcp.json` servers that a repository self-approved in a committed `.claude/settings.json`.

- [ ] **Check retry settings.** Since 2.1.199, subscribers get automatic retries with backoff on transient 429s unrelated to their usage limit, where the turn used to fail. `CLAUDE_CODE_RETRY_WATCHDOG` lifts the cap of 15 on `CLAUDE_CODE_MAX_RETRIES` and raises the default retry count to 300 for non-capacity transient errors.